**Q: If I log in to AWS or gcloud on an SSH host so Claude Desktop on 3P can call the model, is that login limited to model requests?**

No. In an SSH remote session in Claude Desktop on third-party (3P) 20.12914.0 or later, a sign-in kept on a Linux or macOS host is also within reach of the commands that Claude runs there, which can use the same credentials.

The reach can be wide. A gcloud sign-in carries all of the user's Google Cloud permissions. An AWS IAM Identity Center sign-in gives access to every AWS account and role assigned to the user, not only to the role named in the profile.